A genealogy company's desktop app needs its Claude login to begin and end on the researcher's own computer. The developer isn't sure which side should generate the secret values, or whether they can be kept out of the address bar.

For Sign in with Claude (beta), the app does this part itself. It creates and stores `state`, `nonce`, and the PKCE code verifier, then opens the authorization URL in a browser. It also receives the callback and checks two values: `state` must match the stored one, and `iss` must be exactly `https://identity.anthropic.com/users` after URL decoding.

If the app is registered as a confidential client, the request values go in the URL. Keeping them out would take a pushed authorization request, which needs the client assertion (a short-lived JWT from the company's identity provider), and the desktop app doesn't hold that.